**Our tutoring app regenerates the system prompt each lesson stage. Bad idea?**

*It's one continuous Claude conversation with prompt caching, and we swap in new guidance as the student advances.*

Each swap invalidates cached content. The cache follows the order `tools` → `system` → `messages`, and an edit invalidates its own level and everything after it. Rewriting the system prompt therefore discards the cached message history too, and editing tools invalidates the entire cache.

On a supported model, leave the tools and top-level system prompt exactly as first sent, and append a mid-conversation system message (`{"role": "system"}`) with the new guidance. The cached prefix still matches.

Claude Sonnet 5 doesn't offer mid-conversation system messages. On a model without them, migrate to one that supports them if you can; otherwise edit directly and accept the invalidation.